`json_schema` with `strict: true` is the only `response_format` that the Claude API's OpenAI SDK compatibility layer accepts, and the JSON Schema limitations of structured outputs apply to it. Any other value, including `json_object` and `text`, returns a 400 error. The field `response_format.json_schema.description` is ignored, so put that text in a `description` inside `schema` instead.